Claude answered a question about greenhouse humidity, yet the developer at the seed company wants evidence that the request crossed the Claude Enterprise MCP tunnel on Kubernetes and reached the sensor MCP server. The stack's proxy, `mcp-proxy`, logs completed requests. Within 2 minutes of the test tool call, the developer runs:

```bash
kubectl -n mcp-tunnel logs -l app.kubernetes.io/component=gateway \
  -c mcp-proxy --prefix --tail=-1 --since=2m | grep "request completed"
```

The line to find has the connector's hostname in `request_host`, and its `status` field holds the MCP server's response. A `200` or `202` at the time of the request confirms that the tunnel works. Since the command uses `--since=2m`, timing matters, so the developer arranges the tool call and the log search together.